Last quarter a deal team sent out a slide with a bullet running off the edge and an unfilled figure, and the associate responsible wants a check before anything similar leaves her desk. The `/one-pager` command in the Investment Banking plugin, published in Anthropic's anthropics/financial-services repository, includes a visual review as the fourth step of its workflow for one-page company strip profiles.

After creating the slide, Claude is told to do four things in order. It converts the slide to an image for review. It checks for text overlap or cutoff issues. It verifies that all data is populated, with no placeholders. Finally, it shows the preview to the user for approval. The associate therefore sees the rendered slide and can approve it before the delivery step that follows.